**Q: When Claude runs code for me or an image gets transcoded, which geography setting applies? My guess is the one on the request.**

That work follows workspace geo, not the request. On Claude Platform, image transcoding and code execution count as endpoint processing, and workspace geo controls both where endpoint processing occurs and where data is stored at rest. The request-level `inference_geo` parameter covers something else: where model inference runs.

Workspace geo is configured at the workspace level in the Claude Console, separately from inference geo. You set it when you create the workspace, and it can't be changed afterward. At present, `"us"` is the only workspace geo available. On Claude Platform on AWS and Claude Models on Google Cloud (Anthropic managed), workspace geo is not configurable.